# How to Work Through a Zoom Meeting SDK Web UI Customization Question

These steps come from the Component View UI customization reference in the Zoom plugin, a partner-built plugin for Claude that helps with Zoom integrations.

1. **Identify the view type.** Look at how the app calls the Zoom Meeting SDK. Code that uses `ZoomMtgEmbedded.createClient()` is Component View, the npm option. Code that uses `ZoomMtg.*` is Client View, the CDN option. This check comes first because the two views do not expose the same customization options.

2. **Find the entry point.** An app on Component View passes its customization settings at initialization:

   ```js
   client.init({ customize: { ... } })
   ```

   The most common setting there is `customize.meetingInfo`, which determines what the "meeting info" surfaces show.

3. **Clarify any request to remove buttons.** When the goal is to drop default controls such as Participants, Audio, Video or Share, ask exactly which ones should go, and whether the reason is user experience (UX) or compliance.

4. **Answer a UX request with supported options.** Supported `customize` options are the preferred route. When they don't cover the request, explain what can be controlled and what cannot.

5. **Keep CSS out of the primary plan.** Hiding an element with a CSS selector sometimes works, but the Zoom plugin's reference warns that the technique is fragile, that it can break accessibility or flow, and that it may violate intended product behavior. Its instruction is to use the official customization options first.